A startup founder preparing for a board meeting raises the long-run growth assumption in his valuation spreadsheet and watches the company's worth stop making sense. He asks a finance friend what broke.

The friend points to the dcf-model skill in Anthropic's anthropics/financial-services repository, a skill for building discounted cash flow valuations. It warns that a terminal growth rate, the rate assumed after the projection years, creates infinite value when it is greater than WACC, the weighted average cost of capital. The first check is therefore to compare those two numbers.

Four more growth assumption flaws appear in the same list: projection growth rates that are inconsistent with historical performance, ignoring industry growth constraints, revenue growth that is not aligned with unit economics, and margin expansion without operational justification. The founder can review his yearly growth and margin inputs against each of them.